**Q: Why would `multiagent` be null when I read my agent through the Anthropic Terraform provider? Did the lookup miss something?**

Nothing was missed. On the `anthropic_beta_agent` data source, `multiagent` is a read-only attribute that holds the multiagent orchestration configuration of a Claude Managed Agents agent, and it is null when the agent is single-threaded. Its schema has two nested attributes: `coordinator`, which lists the agents the coordinator may spawn as session threads, and `multiagent_20261001`, which contains `advisor`, `subagents` and `workflows`. Test for null before reading into either one.

```hcl
output "is_single_threaded" {
  value = data.anthropic_beta_agent.example.multiagent == null
}
```